# Code review: event handling for Bedrock sessions and threads in Go

This change uses the beta `client.Beta.Bedrock` namespace of the Anthropic Go SDK to follow a session and one of its threads.

```go
stream, err := client.Beta.Bedrock.Sessions.Events.StreamEvents(ctx, sessionID, streamParams)

// GET /v1/sessions/{session_id}/threads/{thread_id}/events/stream
threadStream, err := client.Beta.Bedrock.Sessions.Threads.Events.StreamEvents(ctx, threadID, threadStreamParams)

sent, err := client.Beta.Bedrock.Sessions.Threads.Events.Send(ctx, threadID, sendParams)
```

**Comment 1: the session stream returns one value.** `Sessions.Events.StreamEvents` reads GET /v1/sessions/{session_id}/events/stream and returns `*ssestream.Stream[anthropic.BetaManagedAgentsStreamBedrockSessionEventsUnion]` alone. Assigning it to `stream, err` does not compile.

**Comment 2: the thread stream has the same problem and a wrong path.** `Threads.Events.StreamEvents` also returns no `error`; its type is `*ssestream.Stream[anthropic.BetaManagedAgentsStreamBedrockSessionThreadEventsUnion]`. The endpoint is GET /v1/sessions/{session_id}/threads/{thread_id}/stream, which ends in `/stream`, not `/events/stream`. Its params type is `anthropic.BetaBedrockSessionThreadEventStreamParams`.

**Comment 3: thread events cannot be sent.** `Sessions.Threads.Events` has only `List` and `StreamEvents`. `Send` exists at the session level: `Sessions.Events.Send` takes the `sessionID` and an `anthropic.BetaBedrockSessionEventSendParams`, calls POST /v1/sessions/{session_id}/events, and returns `*anthropic.BetaManagedAgentsSendBedrockSessionEvents`.

```go
stream := client.Beta.Bedrock.Sessions.Events.StreamEvents(ctx, sessionID, streamParams)

// GET /v1/sessions/{session_id}/threads/{thread_id}/stream
threadStream := client.Beta.Bedrock.Sessions.Threads.Events.StreamEvents(ctx, threadID, threadStreamParams)

sent, err := client.Beta.Bedrock.Sessions.Events.Send(ctx, sessionID, sendParams)
```

**Comment 4: paged reads can share a handler.** The two streams carry different union types, but the list calls match. `Sessions.Events.List` (GET /v1/sessions/{session_id}/events) and `Threads.Events.List` (GET /v1/sessions/{session_id}/threads/{thread_id}/events) both return `*pagination.PageCursor[anthropic.BetaManagedAgentsBedrockSessionEventUnion]`.